The threat-monitoring agent that Kwame's security team installs on every laptop gives them a view of activity on each machine. As their Enterprise organization adopts Claude's Chat and Cowork unified, he wants the same agent watching the virtual machines where Claude does its work.

He can do this for one kind of virtual machine. Using the organization's device management (MDM) tool, he can run its endpoint detection and response (EDR) sensor inside the VM on a user's computer. That option is in beta, and the article Run your EDR sensor in Claude Cowork describes it.

The sensor doesn't cover the cloud sandbox, the isolated environment where the new unified Claude experience continues a conversation when a task needs to run code or work with files. Anthropic manages that virtual machine, so Kwame shouldn't count it in his sensor coverage.